**Retrospective: why our tagging job needed a second Admin API key**

*Background.* Our Claude Enterprise organization planned a job that writes project tags, the beta labels such as `cost_code` set to `CC-4410` that reports use to group usage and cost. The work divides three ways. An organization owner creates tag keys (the reporting categories) at https://claude.ai/admin-settings/tags under **Organization settings**. Our job sets each project's values through the Admin API. A report then sums usage and cost by value.

*What happened.* We asked the primary owner for an Enterprise Admin API key and named only `read:project_tags`, because the first milestone was read-only. That scope covers `GET` requests. When we reached the `POST` requests, we needed `write:project_tags`, and our plan to pull project IDs from the Analytics API needed `read:analytics`. A scope can't be added to an existing Admin API key, so the primary owner created a new key with all three, in claude.ai, in the organization that holds the projects.

*A near miss.* One prototype built its HTTP requests by hand and omitted the beta header. Every request to the project tag endpoints must send `ce-project-tags-2026-10-09` in that header. We moved to the Anthropic SDK, which sends it automatically, as the `ant` CLI does. Either tool has to be on its latest version.

*Changes.* Before work starts on a similar integration, we now confirm four things:

1. The organization has access to project tags.
2. An organization owner has created at least one tag key.
3. The Enterprise Admin API key carries every scope that the finished job will use.
4. Requests include the beta header.